Claude Code's reach went well past basic code generation and into transformative business processes, according to what Anthropic said some organizations were discovering as of August 2025. The company offered Brex and Rakuten as examples. This claim appears in "Beyond the obvious: innovative agentic coding applications," the seventh chapter of the guide "Scaling agentic coding across your organization." A note attached to the guide dates its insights and warns that, with agentic coding changing quickly, best practices are still emerging.